For the compiler to find the Zoom Meeting SDK headers along with those of jsoncpp and curl, a freshly created C++ Console Application in Visual Studio needs these paths:

```
$(SolutionDir)SDK\$(PlatformTarget)\h
$(SolutionDir)SDK\$(PlatformTarget)\h\meeting_service_components
$(SolutionDir)SDK\$(PlatformTarget)\h\rawdata
C:\vcpkg\packages\jsoncpp_$(PlatformTarget)-windows\include
C:\vcpkg\packages\curl_$(PlatformTarget)-windows\include
```

The first three sit in the solution's `SDK` folder and the last two in vcpkg's `packages` folder. According to the Meeting SDK Windows reference in the partner-built Zoom plugin for Claude, they belong in C/C++ → General → Additional Include Directories.